**Self-test: what `--on-work` hands to a spawn script**

In self-hosted Claude Managed Agents (beta), `ant beta:worker poll --on-work ./spawn.sh` claims work items and calls a Bash script that launches a sandbox for each one. Answer each question before reading on.

**1. How many environment variables does the poller set for the script?**
Four: `ANTHROPIC_WORK_ID`, `ANTHROPIC_ENVIRONMENT_ID`, `ANTHROPIC_SESSION_ID`, and `ANTHROPIC_ENVIRONMENT_KEY`.

**2. Nobody set `ANTHROPIC_BASE_URL` on the host. Does the script receive it?**
No. That variable reaches the script only if it was set on the poller's host.

**3. A work item can carry a secret that Anthropic issues for its session. Where does the script find it?**
On standard input. The claimed work item arrives there as JSON with a `secret` field, and the poller doesn't set `ANTHROPIC_WORK_SECRET`. The script does it:

```bash
ANTHROPIC_WORK_SECRET="$(jq -r '.secret // empty')"
export ANTHROPIC_WORK_SECRET
```

**4. Which machine needs `jq` for those lines?**
The poller host, because the script runs there.

**5. One of the four poller variables must not enter the sandbox. Which?**
`ANTHROPIC_ENVIRONMENT_KEY`. It gives access to every session in the environment, and the agent's commands can read the worker's environment variables. The worker inside authenticates with the work item's secret instead.

**6. Your launcher isn't Docker and offers to copy the script's entire environment. Accept?**
Decline, since the environment key would be copied too. Forward only the five names that the example `docker run --rm` lists with `-e`: `ANTHROPIC_SESSION_ID`, `ANTHROPIC_WORK_ID`, `ANTHROPIC_ENVIRONMENT_ID`, `ANTHROPIC_BASE_URL`, and `ANTHROPIC_WORK_SECRET`.